**Q: Our managed settings have to switch something to a strict value before sec-default protects the ordinary permission prompt in Claude Code, don't they?**

No, the value does not matter, only that the key is set. The plain prompt is an ask that names nothing and that no host answers. The sec-default mod holds it over an allow from a person's plugin where managed settings set permission policy: any key under `permissions`, or `allowManagedPermissionRulesOnly`, `autoMode`, `disableAutoMode`, `isolatePeerMachines`, `sandbox`, `hooks.PermissionRequest` or the `allowModsToOverrideDenyRules` option, whatever the value. One value does work the other way: an administrator's `true` on `allowModsToOverrideDenyRules` still lifts the hold.